An appliance maker's support chatbot answers questions about a dishwasher. Its developer puts the full manual, about 50KB of text, into the `system` prompt of each Claude API call, so hundreds of customers a day cause the same text to be paid for at full price.

Prompt caching on the Claude API is meant for this pattern: a large piece of context that repeats from one request to the next. The manual is identical every time, which makes it a good fit. The first request costs the full amount, and later requests pay less for the cached portion. In the TypeScript SDK, the manual stays in `system` and one parameter is added:

```typescript
const response = await client.messages.create({
  model: "claude-opus-5-6",
  max_tokens: 16000,
  cache_control: { type: "ephemeral" },
  system: manualText, // about 50KB
  messages: [{ role: "user", content: "Summarize the key points" }],
});
```